On Claude Platform on AWS, your AWS credentials, not an Anthropic API key, prove who you are when registering an OpenTelemetry destination. The request is signed with your access key ID and secret access key and carries your session token in a header. In curl this signing method is AWS SigV4, switched on with the `--aws-sigv4` option:

```bash
curl https://aws-external-anthropic.$AWS_REGION.api.aws/v1/organizations/telemetry_destinations \
    -H 'Content-Type: application/json' \
    -H 'anthropic-version: 2026-10-21' \
    --aws-sigv4 "aws:amz:$AWS_REGION:aws-external-anthropic" \
    --user "$AWS_ACCESS_KEY_ID:$AWS_SECRET_ACCESS_KEY" \
    -H "x-amz-security-token: $AWS_SESSION_TOKEN" \
    -H "anthropic-workspace-id: $ANTHROPIC_AWS_WORKSPACE_ID" \
    -d '{"endpoint_url": "https://gateway.example.com", "workspaces": {"type": "all"}}'
```